While debugging a recipe-scaling tool for a bakery chain, Mei logs where Claude says her interface is showing. With the tool docked beside the chat, the log prints the same word as when the tool fills the whole chat area. She assumes that her logging is broken.

The log is correct. For an MCP App on the web and in Claude Desktop, Claude reports a display mode for each view (one rendered instance of the app's UI), and two values cover three places. A view in the conversation reports `inline`. A view in the side panel reports `fullscreen`, and a view that is full screen also reports `fullscreen`. The `displayMode` field of the host context therefore can't tell Mei which of the two larger places she is in. She should choose her layout from `hostContext.containerDimensions`, the container's size in pixels.